Developers asked to use an AI agent on company code want to know where that code travels and whether it trains models. For an organization with an Enterprise agreement, Anthropic does not train its models on the organization's code or prompts. As for the path, the agent operates on the developer's own machine and communicates straight with Anthropic's API, with no third-party server in between. File edits and commands wait for the user's approval. These are the answers about Claude Code given in the launch announcement of the Claude Code communications kit.